**Q: In the Claude Cookbook moderation rule format I wrote `"when": {"field": "state", "op": "eq", "value": "NJ"}`. State is just another condition, so why is it an "unknown field"?**

Because `state` is a placement context key, not a field extracted from the content, and context keys belong in `scope`. In the JSON rule language of "Content policy enforcement with Claude", a rule has an `id`, an `action` such as `block`, a `when` condition describing the violation, and optionally a `scope` saying where the rule applies. The Python helper `validate_document` rejects `state` inside `when`. Move it:

```python
{
    "id": "nj_gambling_block",
    "action": "block",
    "scope": {"field": "state", "op": "eq", "value": "NJ"},
    "when": {"field": "ad_category", "op": "eq", "value": "gambling"},
}
```

This rule only illustrates the format; the guide's policies are synthetic and aren't compliance guidance.